`terminalTitleFromRename` is a Claude Code setting that can stop `/rename` and `--name` from changing the terminal tab title. `terminalProgressBarEnabled` is another terminal setting, and it can hide the terminal progress bar in terminals that support one. Both keys have the scope Any file, so user, project, local and managed settings are all valid places for them.